**Two ways to give a Voyage API key to Python code**

Python code that embeds text with Voyage AI can supply its API key explicitly or leave it to the environment. The explicit form passes the key as an argument, while the empty call picks up the `VOYAGE_API_KEY` environment variable automatically:

```python
vo = voyageai.Client(api_key="<your secret key>")
vo = voyageai.Client()
```

Both forms appear in the Claude Cookbooks embeddings guide from Anthropic, and both rely on the `voyageai` package, which `pip install -U voyageai` installs.